A developer at a logistics startup has connected several internal tools to Claude through the company's Claude Enterprise account. A colleague in security points out that employees' typed prompts are only one way content reaches the model, since tools return data too. The developer wants to know whether those results get screened.

They do under inference hooks, the inline data loss prevention (DLP) feature that Anthropic released in beta for Claude Enterprise on August 5, 2026. The check that runs on prompts also runs on tool calls. When Claude calls a tool, the tool's response is checked before it is sent back to the model. This includes tools connected through MCP, skills and plugins, three ways of giving Claude tools. The organization's security server returns an allow or deny verdict, as it does for prompts.